**What should my moderation function return when a comment is fine?**

*My Claude prompt only requests an explanation for violations, so I'm unsure how to handle clean comments in Python.*

Read the verdict first and use empty defaults when nothing is wrong. Anthropic's `moderate_message` example does this with `assessment`, the dictionary parsed from Claude's JSON reply:

```python
contains_violation = assessment["violation"]

violated_categories = assessment.get("categories", []) if contains_violation else []
explanation = assessment.get("explanation") if contains_violation else None

return contains_violation, violated_categories, explanation
```

A clean comment therefore produces an empty list and `None`. For a violation, the code pulls `categories` and `explanation` with `.get()`, so a missing key doesn't raise an error. The caller always unpacks the same three values and can branch on the first.